**Rerunning the Claude Approvals check before queueing**

Rerunning the **Claude Approvals** check is the step to take on open pull requests once you move a policy from observe mode to enforcement. A pull request that was only observed can still carry its neutral check, and GitHub counts neutral as passing. Rerun the check on each such open pull request before you add it to a GitHub merge queue. Queued first, it can merge without meeting the policy, the repository file that says who has to approve.